Most of a session with a crossword-construction assistant is light work, such as polishing clues, but filling a stubborn corner of the grid deserves more from Claude. The developer has been opening a second conversation just for that step.

Per-message effort, a beta capability of the Claude Messages API, changes the effort level inside the same conversation. The app adds a `role: "system"` message to `messages` and sets `output_config.effort` on it.

When that message has empty `content` and does nothing except set effort, its placement is loose: it can come after any turn, including an ordinary `assistant` reply. It does have to go after everything already sent, so it cannot be inserted back among earlier turns. If a system message carrying content sits next to it, the pair is judged together and the stricter placement rule for content applies.